**Q: A colleague told me that if I describe our product as just "an AI agent," ip-legal's FTO triage will push back. Is that so?**

Your colleague is right. When a description is vague, such as "an AI agent" or "a database," the `fto-triage` (freedom-to-operate triage) skill in the ip-legal plugin of Anthropic's claude-for-legal repository tells Claude to push once for more. The follow-up reads:

> Give me the technical essence — what does the thing do, how does it do it, and what's the piece you think might be novel? Patent claims live at that level.

Prepare three answers: what the product does, how it does it, and which piece might be novel. The skill's intake also notes that more technical detail makes the triage more real.